Creating a new version of a skill, or listing the versions a skill has, starts from the skill's own URL with `/versions` appended, because versions sit beneath the skill they belong to:

```
POST /v1/skills/{skill_id}/versions   (create a version)
GET  /v1/skills/{skill_id}/versions   (list versions)
```

The Claude API's beta Skills API calls these two endpoints Create Skill Version and List Skill Versions.